**Getting a plan from Claude Code before any source file changes**

For a developer who wants Claude Code to investigate a codebase and lay out its approach first, leaving source files unedited, the permission mode to choose is Plan mode. Exploration there is not limited to reading: Claude also runs shell commands to look around. The outcome is a plan of action, assembled before the actual work begins.